**`/cd` and path-scoped rules in sibling worktrees**

The `/cd` command moves a Claude Code session to another directory. It is one of two ways to get path-scoped rules to load for files in a sibling git worktree: move the session into that worktree with `/cd`, or start Claude Code in that worktree in the first place. Path-scoped rules are rule files, such as those in `.claude/rules/`, whose `paths` frontmatter limits them to matching files, with patterns resolved relative to the rule's base directory.